An engineer scripting Workload Identity Federation (WIF) on Claude Platform reaches a rule that needs `oauth_scope` set to `workspace:manage_tunnels` and finds that an OAuth token cannot create it through the Admin API. A rule scoped `org:admin` meets the same refusal, and so does an attempt to modify one that already exists. OAuth-authenticated callers are confined to rules scoped `workspace:developer` or `workspace:inference`. For every other scope, the place to do the work is the Claude Console.